An event-planning platform is writing an onboarding checklist for conference organizers who want Claude usage charged to their own account. The draft says "have anyone on your team click connect," and the product manager suspects that line will cause failed setups.

She is right to change it. The setup uses Linked billing, in beta on the Claude API as part of Claude Platform OAuth, where a person approves the app so that their Claude organization pays for its usage. Whoever approves must hold the Admin or Billing role in the specific organization being linked. A role in some other organization doesn't help. The checklist should open with a step asking the organizer to find a colleague who has Admin or Billing in the Claude organization that will pay, and to have that colleague do the approval.